A weather briefing service for sailors runs two deployments, one on the Claude API and one on Claude Models on Google Cloud (Google managed). After both are pointed at Claude Opus 5.6, the dashboards show 400 errors from the first and 403 errors from the second. The on-call engineer opens two separate incidents.

One cause can explain both. Claude Opus 5.6 requires 30-day data retention unless the organization is eligible to use it with zero data retention (ZDR), and the platforms report an unmet requirement differently:

| Platform | Error |
|---|---|
| Claude API | 400 |
| Claude Models on Google Cloud (Google managed) | 403 |

On Google Cloud the 403 error persists until data sharing is turned on. For the Claude API deployment, the engineer should check whether retention needs to be turned on. Claude Opus 5.5 has no such requirement.